**The four states a Bedrock Managed Agents session can report**

Code that branches on the state of a Managed Agents session (beta) on Amazon Bedrock has four strings to handle: `"idle"`, `"running"`, `"rescheduling"` and `"terminated"`. A session reports exactly one of them at a time. The value comes back in the `BetaManagedAgentsBedrockSession` object, which the Create Session endpoint returns, and the field that carries it is called `status`.